File creation is the Claude app capability that lets Claude make and edit spreadsheets, documents, presentations and PDFs directly. Claude works on the actual file and hands it back, so the user can keep editing it. The feature is meant to remove hours of manual busywork, such as formatting a document or assembling a slide deck by hand. People on a Team or Enterprise plan can find additional information about code execution and file creation security under "Configuring network access".